`PORT`, `HOST` and `QUICKSTART_MODEL` are optional `.env` settings of the Chat SDK × Claude Managed Agents quickstart. `PORT` sets where the server listens, defaults to `3000`, and also serves the chat UI. `HOST` is the bind address and defaults to `127.0.0.1`; it should be set to `0.0.0.0` only after replacing the demo `getUser` function, which trusts every caller. `QUICKSTART_MODEL` overrides the agent's model and is applied by `npm run setup` and `npm run update-agent`.